**Our app mixes agent sessions with one-shot summarization calls. How should I wire it for self-hosted Claude Managed Agents?** *The summaries use the Messages API.*

Use two SDK clients. The first points at your self-hosted server and handles Managed Agents traffic such as agents, sessions, and events. The second calls the Claude API or your inference provider, and the summarization requests go through it.

The split is required because your server only serves Managed Agents. A Messages API request sent to it comes back with a `404` error, and so does a request to any other API outside Managed Agents. If summaries start returning `404` after the move, they are being sent through the client that targets your server.